**Q: Is there a way to count Zoom Video SDK minutes inside my own app instead of pulling them from Zoom's servers?**

Yes. The "Minutes Calculation for Billing" guide in the partner-built Zoom plugin for Claude (GitHub repository anthropics/knowledge-work-plugins) lists this as Method 3, client-side tracking. Usage is tracked locally in your SDK application: the app notes when each participant joins and leaves, then adds those durations into participant-minutes, the unit the guide gives for Video SDK billing.

Two sample classes come with it, both named `UsageTracker`: one for React Native/JavaScript and one for Windows/C++. The guide's other Video SDK methods are the Session Quality API (Method 1), which it recommends as the most accurate, and real-time webhook tracking (Method 2).